Sachin Malhotra, an engineer on Anthropic's Continuous Integration (CI) team, argued in an August 18, 2026 article that "the only way to keep up with agentic coding is agentic CI." He said Claude had absorbed the tedious parts of his job, the after-hours disruptions and the incident communications. That shift, by his account, allowed him to focus on medium- and long-term architectural changes that improve system reliability.